**Studying how the platform is organized. If I lock every tool down with `always_ask`, does that move Claude Managed Agents into the HIPAA-eligible group?**

It doesn't. A permission policy such as `always_ask` controls when a tool call runs, in this case by making each call wait for your approval. HIPAA eligibility is a separate status, and for Claude Managed Agents it is "not eligible". That status applies to all Managed Agents sub-features, with permission policies among them, so no choice among `auto`, `always_ask` and `always_allow` alters it.

Three endpoints fall under this status: `/v1/agents`, `/v1/sessions` and `/v1/environments`. Claude Managed Agents permission policies are in beta on every model.